Ben is moving Claude Desktop on Windows and Mac computers from a cloud provider to Claude Enterprise, and he needs each user's earlier chats and projects to land in the right organization.

The key for this is `importThirdPartyHistoryIntoOrgUUID`, needed whether everyone moves or users can switch. Ben copies the **Organization ID** from **Organization settings > Organization and access** and enters it without braces. The value stored in the registry or a profile carries no quotation marks.

On Windows, he runs this in an elevated PowerShell window:

```powershell
reg add "HKLM\SOFTWARE\Policies\Claude" /v importThirdPartyHistoryIntoOrgUUID /t REG_SZ /d "YOUR-ORGANIZATION-UUID" /f
```

On macOS, he adds the key to a custom settings payload for the preference domain `com.anthropic.claudefordesktop`:

```xml
<key>importThirdPartyHistoryIntoOrgUUID</key>
<string>YOUR-ORGANIZATION-UUID</string>
```